**Reply to a colleague planning an async-tool agent on Amazon Bedrock**

You asked whether context editing, the Claude feature that clears selected content from conversation history, will work for your deployment, and whether anything could surprise you.

Your platform is covered. Context editing is offered in beta on Amazon Bedrock, bedrock-runtime included, and likewise on the Claude API, Claude Platform on AWS, Microsoft Foundry, and Claude Models on Google Cloud in both the Anthropic managed and Google managed forms. It is eligible for zero data retention (ZDR), with restrictions for Covered Models, and its edits (tool use clearing and thinking clearing) are applied in real time.

The beta header `context-management-2025-06-27` turns it on in API requests, with support for tool result clearing and thinking block clearing.

Check your model against the feature's supported list:

- `claude-opus-5-6`, `claude-opus-5-5`, `claude-opus-5`, `claude-opus-4-8`, `claude-opus-4-7`, `claude-opus-4-6`, `claude-opus-4-5-20251101`
- `claude-sonnet-5-6`, `claude-sonnet-5-5`, `claude-sonnet-5`, `claude-sonnet-4-6`
- `claude-haiku-5-5`, `claude-haiku-4-5-20251001`
- `claude-fable-5-2`, `claude-fable-5-1`, `claude-fable-5`
- `claude-mythos-5-2`, `claude-mythos-5-1`, `claude-mythos-5`, `claude-mythos-preview`

The surprise concerns your async tools. If your application answers a tool call with `status: "running"`, the tool result clearing strategy (`clear_tool_uses_20250919`) will never clear that call. Its results are protected too, and the protection continues after the call has ended. Such a call is also ignored when the strategy counts for `keep` or for a `trigger` in `tool_uses`. Plan for those tokens to stay in the prompt, because this strategy will not reclaim them.